The `enabled` key under `workflows:` controls dynamic workflows (beta) on a self-hosted Claude Managed Agents server. It goes in the settings file, not in `.env`, and the change must be applied:

```yaml
workflows:
  enabled: false
```

This turns the feature off but doesn't stop workflow runs that are already open. Those background executions of agent-written scripts continue until they finish or until you end each run.